A continuous improvement lead recognizes a defect that his plant supposedly fixed before. The earlier action was closed, yet the same fault is back, and he wants the new report to deal with that history.

The root-cause-capa skill in Anthropic's Claude for Manufacturing plugin handles this in D7 of the 8D, the corrective action report with sections D1 to D8. D7 is the system-level change. One of the skill's computed pattern checks is recurrence, carried forward from the search made when the NCR (nonconformance record) was created. Where that check found a CAPA (corrective and preventive action) that failed, D7 addresses why the earlier fix did not hold. D7 is populated from the evidence whenever the 8D is produced, along with D1 to D5.